**Someone told me Claude's code execution containers are wiped after five quiet minutes, so I was about to build a keep-alive ping. Needed?**

Five quiet minutes don't wipe the container. A code execution container used for programmatic tool calling on the Claude API (tool version `code_execution_20260120` or later) is checkpointed after about 5 minutes of inactivity, and a later request that sends its ID restores it. The limit that counts is 30 days from the container's creation: at that point it expires, so restoring works only for requests inside that window.

Two cautions apply. The `expires_at` timestamp in the response is a shorter rolling value and doesn't report the 30-day limit. Also, a tool call that Claude's code is waiting on times out after about 4 minutes.